**Briefing: what unset, empty, null and zero mean in `anthropic_beta_effective_spend_limits`**

The `anthropic_beta_effective_spend_limits` data source of the public beta Anthropic Terraform provider reports members' spend limits and spend as rows in `items`. Several of its values that look like "nothing" carry distinct meanings.

**Arguments.** The three optional arguments are `max_items` (Number), `period` (List of String) and `user_ids` (List of String).

| Setting | Result |
|---|---|
| `max_items` unset | All items are fetched |
| `max_items = 0` | All items are fetched |
| `period` omitted | One row per period each member resolves a spend limit for |
| `period = []` | Matches nothing |
| `user_ids = []` | Matches nothing |

Zero and the empty list pull in opposite directions. A zero for `max_items`, the maximum number of items to fetch, returns everything, while an empty filter list returns no rows. When filled, `period` restricts the report to the listed limit periods, and `user_ids` restricts it to at most 100 members given by tagged user ID (`user_...`).

**Returned values.** Under `items.actor.user_actor`, a null `email_address` does not prove deletion, since it also occurs when the account is unavailable. A null `name` can mean an unavailable account, a deleted account or no name set. The Boolean `deleted` is the direct signal, being true only when the underlying account has been deleted. The sibling attribute `scoped_api_key_actor` holds just `scoped_api_key_id`.

A `period_to_date_spend` of `"0"` may reflect a spend reading that is temporarily unavailable, so it is not firm evidence that the member has spent nothing in the current period.